A venture investor hears that a portfolio prospect more than tripled its AI accuracy score. She wants to learn how much of such a jump can come from changing tools and how much from further tuning.

OffDeal's numbers separate the two. The AI-native investment bank runs an internal eval, a benchmark that scores its agent Archie on complex M&A queries. In Anthropic's case study, CEO Ori Eldarov said: "Just switching to the SDK moved our score on that eval from 25% to 60%." The SDK is the Claude Agent SDK, and he described the switch as a few lines of code. Later improvements to MCP (Model Context Protocol) design and prompting pushed the score to 85%. Eldarov noted that the 60% is a composite score across complex qualitative and quantitative rubrics, not a simple pass/fail rate.